An agent that should benefit from what it learned on earlier runs needs two abilities: recording lessons and looking them up afterward. Giving both to Claude Fable 5 tends to pay off, because this model does especially well when past lessons are within reach. The arrangement is called a memory system, and a developer can build one from something as plain as a Markdown notes file.